"Constrained product" is a term from Anthropic's Cyber Verification Program (CVP), the program through which organizations can apply to offer certain types of cyber products on Claude. It describes something an organization has built for defensive security work and that its customers use. Two limits define it: those customers can't direct the model, and they can't see the model's raw output. CVP takes applications for such products for Defense Access, with data retention required.